`managed-agents-2026-04-01` and `dreaming-2026-04-21` are the two beta headers listed as required for dreams in Claude Managed Agents. A beta header gives a request access to experimental features and new model capabilities that have not yet become part of the standard API. Dreams, which are in research preview, are asynchronous jobs that review an agent's memory store and past session transcripts to produce a cleaned-up output store. With an SDK, the right header is set on each call automatically.